The Cloudflare connector for Claude supports two kinds of work. First, a user can search the Cloudflare API and its docs. Second, the user can read, create, update or delete resources in their Cloudflare accounts. The resource types named in its listing are Workers, DNS, R2, D1, KV and Zero Trust, followed by "and more," so the list is not exhaustive.